Wedding planning involves two kinds of help. An events agency's coordinator agent should delegate directly to a venue-finding agent, while the workflows it starts should be able to use a budget-checking agent.

The Anthropic Terraform provider keeps a separate list for each. On the beta `anthropic_beta_agent` resource for Claude Managed Agents, both live inside the `multiagent_20261001` object. `subagents.enabled.predefined_agents` names the agents the coordinator can delegate to, and `workflows.enabled.predefined_agents` names the agents a workflow can use. The two settings share one shape:

```hcl
multiagent = {
  multiagent_20261001 = {
    subagents = { enabled = { predefined_agents = [
      { agent = { id = anthropic_beta_agent.venues.id, version = anthropic_beta_agent.venues.version } }
    ] } }
    workflows = { enabled = { predefined_agents = [
      { agent = { id = anthropic_beta_agent.budget.id, version = anthropic_beta_agent.budget.version } }
    ] } }
  }
}
```

Entries that reference `version` this way track their agent, so an apply that changes the venue or budget agent also updates the list.